**Vault credential validation**

Vault credentials in Claude Managed Agents (beta) are stored as provided and are not validated until session runtime. An invalid credential shows up during the session as an authentication error or a downstream error. That error is emitted, but it does not block the session from continuing. The behavior is the same for all credential types.